**Q: My per-user Claude Tag rows don't add up to the Claude Tag total, and the IDs don't match our claude.ai users. Why?**

Both are expected on the Claude API's beta endpoint `GET /v1/organizations/analytics/usage`. The `claude_tag_user_id` dimension holds a Slack user ID, such as `U0123ABCDEF`, for the member that Claude Tag (Claude in Slack) usage is attributed to. It is not a claude.ai user ID.

The shortfall comes from Claude Tag usage that isn't attributed to a single user, for example `monitoring` usage (Claude watching a channel) and `proactive` usage that Claude initiated. That usage has a null `claude_tag_user_id`, as does all usage that is not Claude Tag, so per-user rows can sum to less than the total.

This dimension also cannot be combined with `group_by[]=rbac_group_id` or the `rbac_group_ids[]` filter.